**So HumanLayer's first prototype was a bot that deleted old database tables with nobody checking?**

Not unsupervised, no. The minimum viable product (MVP) that Dexter Horthy built in August 2024 kept people involved. He described it to Anthropic as "an agent that would coordinate with humans in Slack and could do basic cleanup, like dropping any table that hadn't been queried in 90+ days." He added: "We weren't comfortable with an AI application running raw SQL unsupervised, so we wired in some basic human approval steps." Horthy demoed the MVP to startups across San Francisco and won his first paying customers, progress that landed HumanLayer in Y Combinator's F24 batch.